**Why trimming history can lose cache hits and thinking**

If a Claude API application clears old content mid-conversation and then loses its cache reads past that spot, the cause is the edit itself, because each context edit breaks prompt caching from there forward. Losing later thinking has a narrower cause. It happens when the client modifies earlier turns and the model in use is one that runs the preserved-thinking check.